**If I give a teammate a Compliance Access Key with `read:compliance_user_data` for a reporting script, could a bug in it wipe our chats?**

Not with that scope alone. Compliance API `DELETE` endpoints on chats, files, projects and code artifacts require `delete:compliance_user_data`. It is kept separate from `read:compliance_user_data` so that read-only audit keys cannot delete content. A delete call from your teammate's key would fail with a 403 `permission_error`:

```text
Missing required scopes. Got: ['read:compliance_user_data'] Needed: ['delete:compliance_user_data']
```

Should a job really need to delete content, create a new Compliance Access Key with `delete:compliance_user_data` selected. The scopes of an existing key can't change after it is created.